**My dotfiles manager handles `~/.claude`, and I heard Claude Code rejects symlinks when saving workflows. Am I stuck?**

Your setup still works. Before saving a dynamic workflow (a script that orchestrates many subagents), Claude Code checks the destination for symlinks and shows an error instead of writing through one, but the check differs by location.

For the personal location, `~/.claude/workflows/`, it refuses only when the target file itself is a symlink. That is why a `~/.claude` directory managed by a dotfiles tool is fine.

The project location is stricter. Claude Code refuses to save there if `.claude`, `.claude/workflows`, or the target file is a symlink.